Allergy planning is the stated purpose of one widget available inside Claude conversations through a marketplace plugin powered by Tomorrow.io. To support that planning, the widget shows levels of tree pollen, grass pollen and weed pollen. Its name is Pollen Forecast, and the plugin that provides it, alongside weather, air quality and wildfire-risk widgets, is the Tomorrow.io Weather MCP App.